# Three hard-coded assumptions to retire from a tool-using Claude API application

A Python or TypeScript application that drives a browser through the Claude API may carry assumptions that the October 2026 releases made obsolete.

**Assumption 1: "We keep our own list of which models can skip up-front thinking."** The request setting `thinking: {type: "between_tools"}` turns off up-front thinking. Beginning October 15, 2026, the Models API states whether each model accepts it. Call either endpoint and read the capability field:

```text
GET /v1/models
GET /v1/models/{model_id}

capabilities.thinking.types.between_tools
```

The first call lists models and the second looks up a single one. Either can replace a table maintained by hand.

**Assumption 2: "We have to write the browser tool loop ourselves."** Beta classes for the browser use tool and the computer use tool were added in Python SDK 1.12.0 and TypeScript SDK 0.132.0. After you subclass one and supply a method for each tool, backed by your own browser or desktop automation, the SDK takes over the tool loop. It also runs your approval callback and, for the browser, the URL and file policies that you set.

**Assumption 3: "A cache read costs 0.1x the input price on every model."** A cache read is a reuse of prompt content stored through prompt caching, and its price varies from model to model. Claude Sonnet 5.5 shows why a global constant fails. On October 7, 2026, its cache reads moved from 0.1x to 0.05x the base input price, a drop from $0.20 USD to $0.10 USD per million tokens. Cache writes and all other prices did not change. Store the cache read rate per model in any cost-tracking code.